**My laptop has Helm 3.12 and cosign 2. Can I deploy the Claude Enterprise MCP tunnel stack with those, and how much capacity should I reserve?**

Upgrade both first. The deployment needs Helm 3.19 or later and cosign 3 or later, along with `kubectl` and OpenSSL 3. Run the setup commands in bash or zsh.

For capacity, your Kubernetes cluster needs room for three pods, each requesting 1 CPU and 1 GiB of memory, which totals 3 CPUs and 3 GiB. Two pods run normally, and a rollout adds one more, so sizing for only the running pair leaves no space for the third.